**Briefing: The Spanner Plugin in the Claude Marketplace**

Spanner is a plugin offered in the Claude Marketplace on claude.com, at the address claude.com/marketplace/plugins/spanner. Its listing describes its purpose in a single sentence: "Connect and interact with Spanner data using natural language." A person who uses it reaches Spanner data and works with that data by writing requests in everyday words.

*Category.* The marketplace sorts plugins into categories, and the Spanner plugin sits under Databases.

*Contents.* Each item that the plugin brings with it appears under the listing's heading "What's included." For Spanner, that heading shows exactly one entry. The entry is a connector, it carries the same name as the plugin, Spanner, and it is labeled "Runs on your computer." The connector therefore operates on the user's own machine.

*Developer tier.* The listing also reports a developer tier, and the Spanner plugin's tier is Verified. The marketplace explains the label with this sentence: "Verified plugins come from developers whose identity Anthropic has verified." The wording concerns who the developer is, so the Verified label on Spanner tells a reader that Anthropic has confirmed the identity of the developer behind the plugin.

*Getting it.* The listing carries an "Add to Claude" link, which opens in a new tab.